Getting a shared screen rendered in a Windows window through the Zoom Video SDK's Canvas API takes three steps. Ask the `IZoomVideoSDKShareAction*` (not the user object) for its canvas with `pShareAction->getShareCanvas()`, stop if that canvas is null, and then pass the window handle and an aspect to the subscribe call, comparing the result with the success code:

```cpp
ZoomVideoSDKErrors ret = shareCanvas->subscribeWithView(
    shareWindow_,
    ZoomVideoSDKVideoAspect_Original
);

if (ret == ZoomVideoSDKErrors_Success) {
    // Successfully subscribed
}
```

The method that does the subscribing is `subscribeWithView`.